**Missing Claude Code features in IntelliJ, PyCharm or another JetBrains IDE**

When Claude Code features don't show up in a JetBrains IDE after installation, look first at where you started `claude`: it should be the project's root directory. A full IDE restart is also worth repeating, since one may not be enough. The IDE settings show whether the plugin is switched on. Under JetBrains Remote Development, the remote host is where the installation has to be. These steps cover an installed but inactive Claude Code JetBrains plugin.